**Briefing: how three Montgomery County Food Bank staff members describe Claude**

Anthropic's case study on Montgomery County Food Bank in Texas quotes three staff members on what Claude has done for their work. Each speaks from a different role.

*Scott Burns, President and CEO.* Burns said the largest effect so far was work the team would not have tried before. His example was benchmarking against peer food banks using Form 990 filings, the financial statements that nonprofits publish, which would otherwise have required a consulting firm. "We're doing things we wouldn't have done but for Claude," he said. Looking ahead, he made a prediction: "The biggest impact will be the ability to do new and impactful things that I wouldn't have been able to do otherwise." He added, "I'm going to be a much better steward of dollars as a result of this capability."

*Jay Martin, Marketing and Communications Manager.* Martin, an early adopter of Claude at the food bank, framed the benefit in terms of team size: "If you want your team of five to feel like a team of 15, use Claude. It allows more focused and precise work."

*Stephanie Arend, Data Analytics Manager.* Arend spoke about one model, Claude Fable, and what surprised her most about its leap forward. In her view it felt like the first model that did more than answer a question or task, giving her "a runway to bigger ideas and angles I hadn't even considered."

Burns and Arend stress work and ideas they would not otherwise have reached, while Martin stresses how much a small team can do.